Tomás maintains an automation job for a university research group. After the job removes an unused key configuration, he wants it to write a log line confirming exactly what was removed, and so far he has only been printing the raw response.

The Claude API's Delete External Key endpoint, `DELETE /v1/organizations/external_keys/{external_key_id}`, returns an object on success that gives him both pieces. The `type` field is set to `"external_key_deleted"`, and the `external_key_id` field is a string holding the ID of the deleted External Key. His job can check that `type` equals `"external_key_deleted"` and then log the value of `external_key_id`. The response also carries an `id` field with the same value, but that field is deprecated, so his log line should read `external_key_id`.